**Worked example: a retailer with conflicting goals in Netomi's ADX Studio**

ADX Studio is Netomi's Agentic Digital Experience (ADX) product, which enables a whole website to adapt to each browsing customer inside the brand's policies. Netomi's CEO, Puneet Mehta, calls ADX a new category in which the enterprise sets direction and the experience forms around the customer. Netomi President Justin Wexler illustrated it with a hypothetical retailer.

**The problem.** The retailer wants more repeat purchases without driving up returns or hurting customer satisfaction. Those goals can pull against each other.

**Step 1: describe the priorities.** The team states them in natural language in Cortex, the Claude-powered interface in ADX Studio, where Claude reasons through the trade-offs.

**Step 2: simulate.** In Netomi's Experience Simulator, the team watches how ADX responds to synthetic customers who differ in history, goals and circumstances.

**Step 3: refine.** Objectives and policies are adjusted before deployment.

**Step 4: let ADX balance the goals during each visit.** Wexler said ADX uses multi-objective optimization, meaning that it weighs several aims at once: the chance of an immediate purchase is balanced against its effect on returns, customer satisfaction and the longer-term relationship. Two shoppers show the difference. A returning customer might see an easy way to reorder something they buy regularly. Someone who just bought that same product would not be prompted to buy it again.

**Step 5: measure.** The live experience is measured against the objectives and policies that the team refined.

At no step does the team have to script every possible customer journey. It directs the outcomes it cares about.